The sample plan.md in Anthropic's "The AI-native SDLC playbook" shows what an approved implementation plan from Claude Code plan mode looks like. It is written for an example feature, claims status self-service, and has four sections: "Files that change," "Order of work," "Risks," and "Proof," which lists the tests and checks that show the change works.

```
# Plan: claims status self-service (from intent.md 2026-06-02)

## Files that change
portal/src/claims/StatusPanel.tsx (new), claims-api/routes/status.py,
claims-api/tests/test_status.py

## Order of work
1. Add the status endpoint behind existing auth.
2. Panel against the endpoint.
3. Wire into the portal nav.

## Risks
The claims-core API rate-limits at 50 rps; the panel must cache.

## Proof
test_status.py covers the four claim states; screenshot matches the
approved mock.
```